**Q: I always assumed Opus was the top of the Claude range. The project brief asks for the "most capable model", so that's Opus?**

No, that phrase maps to Claude Fable 5.2, whose model ID is `claude-fable-5-2`. The same goes for a request worded as "most powerful". If someone on the project shortens it to "fable" or writes "fable 5.2", they mean this one ID as well, so all four phrasings resolve to a single string.

Claude Fable 5.2 is an active model with a 1M context window and 128K max output. To check its live limits, retrieve it from the Models API with the Python SDK:

```python
m = client.models.retrieve("claude-fable-5-2")
m.max_input_tokens   # context window
m.max_tokens         # max output tokens
```

A request for plain "opus" would give you `claude-opus-5-6`, which is a different model.